**Q: The Dockerfile in the Zoom plugin's S2S OAuth with Redis example is based on Node 18 and runs `index.js` directly, right?**

Right. The Server-to-Server OAuth with Redis example in the partner-built Zoom plugin (anthropics/knowledge-work-plugins) uses this Dockerfile for its Express app:

```dockerfile
# Dockerfile
FROM node:18
WORKDIR /app
COPY package*.json ./
RUN npm install
COPY . .
CMD ["node", "index.js"]
```

The base image is `node:18` and the working directory is `/app`. The build copies the `package*.json` files first, runs `npm install`, and then copies the rest of the application code. The container starts with `CMD ["node", "index.js"]`, where `index.js` is the example's main application file.